**I want a two-row status bar in Claude Code but I'm not sure how to lay it out. What goes where in the multi-line example?**

Claude Code's multi-line status line example puts the model name in cyan, the directory name and the git branch on row one. Row two has a color-coded progress bar for context window usage, the usage percentage, the estimated session cost in yellow, and the elapsed time. In the Python version, the last two statements print those rows from variables computed earlier in the script:

```python
print(f"{CYAN}[{model}]{RESET} 📁 {directory}{branch}")
print(f"{bar_color}{bar}{RESET} {pct}% | {YELLOW}${cost:.2f}{RESET} | ⏱️ {mins}m {secs}s")
```

`CYAN`, `YELLOW` and `RESET` hold ANSI color escape codes, and `bar_color` depends on context usage.